Anyone maintaining an internal list of which Claude features are still in beta had one line to change on October 20, 2026, if the list was for a Claude Enterprise organization. The feature that left beta for those organizations that day was inference hooks. Their name resembles organization webhooks, but those are a separate Admin API feature that entered beta on that date with the `webhooks-2026-10-07` header.